Provisioned Throughput is the Amazon Bedrock hosting that a finetuned Claude model needs before it can be used. According to the August 2024 Claude Cookbook tutorial for Claude 3 Haiku, you must host the finetuned model this way, and once it is ready with Provisioned Throughput you can invoke it through the Bedrock API. The tutorial's Python code then refers to the hosted model by its Provisioned Throughput ARN when it sends a request.